Editing the `tools` param partway through a conversation costs you the prompt cache for all content sent up to that point. The `inline-tools-2026-09-15` beta avoids the edit by delivering a tool change as a message, leaving `tools` identical to its original value on each request. You must opt in yourself with `betas=["inline-tools-2026-09-15"]`, since the Anthropic Python SDK tool runner won't include the beta automatically. On a runner from `client.beta.messages.tool_runner()`, the methods that send these messages are `runner.add_tools()` and `runner.remove_tools()`.